**One service, both Bedrock endpoints: two installs?**

*Part of our Python app talks to `bedrock-runtime` and a newer part will use `bedrock-mantle`. What do I install and import for each?*

A single install handles the dependencies for both paths:

```bash
pip install "anthropic[bedrock]"
```

The client class is what differs, and the Anthropic Python SDK pairs it with the Amazon Bedrock endpoint you call. Code that uses the `InvokeModel` API on the `bedrock-runtime` endpoint takes `AnthropicBedrock`. Code that targets the `bedrock-mantle` endpoint takes `AnthropicBedrockMantle`. Both import from the base `anthropic` package:

```python
from anthropic import AnthropicBedrock        # InvokeModel on bedrock-runtime
from anthropic import AnthropicBedrockMantle  # bedrock-mantle
```